**Startup checks on the `request` hook file**

The `request` file, the request hook of Claude Code's self-hosted Agent Proxy, must be a regular file with an execute bit, or the proxy refuses to start. Ownership and permissions are checked along the whole path as well. The proxy won't start if the hooks folder named by `SELF_HOSTED_AGENT_PROXY_HOOKS_DIR`, the `request` file, or any directory above them is group-writable or world-writable, or belongs to anyone other than root or the proxy's account.